**I keep my budget in a Tiller spreadsheet. Is there some way to have Claude look at it so I can just ask about where my money is going?**

Yes. Tiller has a plugin in the Claude marketplace, and its purpose is to connect Claude to the transactions stored in your Tiller spreadsheet. The listing sums it up in one line: "Connect to your transactions in your Tiller spreadsheet". With the plugin added, Claude can access those transactions, and you can put questions about your spending to it directly. The plugin's page in the Claude marketplace carries an "Add to Claude" link, which opens in a new tab.